Scheduled deployments are the native scheduler of Claude Managed Agents, Anthropic's hosted agent harness. A deployment is created with `POST /v1/deployments` and carries a cron expression and a timezone:

```
schedule:{type:"cron", expression, timezone}
```

The documentation page is `/managed-agents/scheduled-deployments`. The author of cma-primitives.md, a feature inventory in the anthropics/launch-your-agent repository, noted that the docs path `/deployments` returned a 404. That missing page misled the author's first pass, and the inventory was later corrected to say that scheduling is native.